Microsoft Foundry (hosted on Azure) carries compaction with preserved thinking in beta on four models: Claude Opus 5.5, Claude Sonnet 5.6, Claude Sonnet 5.5, and Claude Haiku 5.5. The capability, reached through the Messages API, lets thinking blocks stay valid in turns kept after an API-written summary. Its list on this platform includes no Claude Fable model, no Claude Mythos model, and not Claude Opus 5.6.